**Testing a disabled telemetry destination**

A telemetry destination that is disabled can still be tested in the beta Claude API. Three things are unaffected by any such test, whether the destination is disabled or not: its configuration, its `state` and its `delivery_health`. The operation that behaves this way is Test a Telemetry Destination, called with the destination's ID in the path:

```
POST /v1/organizations/telemetry_destinations/{destination_id}/test
```